Share projects is a capability in Claude Enterprise custom roles that lets members share projects with other users, with groups, or with their organization. Turning the capability off doesn't change shares that already exist. It also has an exception: the new version of projects, which is in beta, can't be shared. Like other capabilities, it can be granted or restricted in each custom role.